# Review: Google Cloud grants for the self-hosted Agent Proxy's service account

Sessions' calls through a `gcp_access_token` entry run as the self-hosted Agent Proxy's Google Cloud identity, so its roles decide what sessions can do. A teammate proposed these grants:

```text
1. Editor on the project that hosts the proxy VM
2. roles/aiplatform.user on the models project
3. Service Account User on the orchestrator's service account
4. A read-only role at the folder level
5. Keep: Service Account Token Creator for the federated principal
```

**Line 1: reject.** Owner and Editor are ruled out, along with every role that grants roles or creates service account keys. The identity also must not deploy code in a project containing the proxy, its service account, its secrets, a runner, or the orchestrator.

**Line 2: replace.** `roles/aiplatform.user` can run training jobs too. For model calls in any project, define a custom role containing `aiplatform.endpoints.predict`.

**Line 3: reject.** Neither Service Account User nor Service Account Token Creator may be granted on the identity itself, on the orchestrator's service account, or on their project, folder, or organization. More broadly, the identity shouldn't impersonate, or run code or commands as, itself, the orchestrator, or any identity that can access the proxy's secrets or a proxy, runner, or orchestrator disk.

**Line 4: inspect first.** Some read-only roles include read access to disks, a right that this identity must not hold. Examine roles at each level, starting with each VM's disk and service account and ending at the organization.

**Line 5: approve with a condition.** A credential file that uses impersonation, or federation for ID tokens, needs this grant, so it stays. Sessions must never use the federated principal or source credentials that hold it.